**`inference_geos[]=not_available` and the new `null` values**

`inference_geos[]=not_available` still selects rows with no inference geo in Claude's beta Usage and Cost Analytics API, although those rows now show `inference_geo` as `null` rather than the legacy `"not_available"`. Usage with no tier likewise has a `null` `service_tier` where the legacy Usage and Cost API wrote `"standard"`. The default workspace moves the opposite way, from `workspace_id: null` to its real ID. Claude Enterprise organizations are the exception, since `workspace_id` is `null` for them.